**`clock.settle()` on the Claude Code mock clock**

`await clock.settle()` runs timers that are already due without changing the time. It is a method on the mock clock returned by `mock.clock(on)` in the `claude-code/testing` kit for Claude Code mods. A typical case is a chain of zero-delay `$.clock.after` calls in the mod. By contrast, `clock.advance` moves the time forward while it runs timers.

```typescript
const clock = mock.clock(on)
// ...fire the event that starts the mod's timers
await clock.settle()
```